Helen handles budgets for a small nonprofit. In Claude Code she `@`-mentions a spreadsheet named `grants.xlsx` and asks for the totals, but Claude hasn't seen a single number from it.

The Read tool in Claude Code refuses any file whose extension it treats as binary, and `.xlsx` is one of those, along with `.parquet`, `.heic`, and `.zip`. When someone `@`-mentions a file that Read refuses, Claude receives the file's path but not its contents, which explains what Helen saw.

The spreadsheet can still be reached by another route. The error from Read points Claude to a different way to read the format, such as a skill (a reusable prompt-based workflow) for that file type or a shell command. Helen can ask Claude to open the spreadsheet through one of those.